Why does Ambral's research engine rely on sub-agents? The idea came out of day-to-day software development. While writing code for the account-management startup, CTO Jack Stettner used subagents to research several areas of the codebase in parallel, and he said that how well they helped him led him to apply the same approach inside the product. The subagents he credited, in Anthropic's article of November 17, 2025, were those of Claude Code.